Content reuse is marked critical in the initiating-coverage skill's quality checklist, part of Anthropic's anthropics/financial-services repository. The Company 101 sections of the report, pages 6-17, are copied from the Task 1 company research almost verbatim, with only formatting changes. Claude does not rewrite that material. New writing effort goes to the quantitative sections: financial analysis, projections and scenarios.